An open-source maintainer, Sipho, updates Claude Code and notices two differences. A mention of `#123` no longer turns into a link, and some slash commands a friend told him about are absent from his menu. He suspects that his install is broken.

Both are deliberate changes in Claude Code 2.1.84. Issue and PR references now become clickable links only when written in the full form `owner/repo#123`. A bare `#123` is no longer auto-linked.

The missing commands depend on how he is authenticated. Slash commands that are unavailable for the current auth setup, such as `/voice`, `/mobile`, `/chrome` and `/upgrade`, are now hidden instead of shown. If one of them is unavailable under Sipho's auth setup, it does not appear for him.